Every brand-new subscription fails on Ingrid's callback proxy. Her logs show a POST for an identifier that her lookup table has never held, so the proxy rejects it. She is hitting the first-subscribe case of webhook mode in the MCP Events extension (SEP-3415, created 2026-10-05), which the non-normative SDK guidance describes.

On a first `events/subscribe`, a `verification` envelope names an `id` that the webhook receiver has not seen yet, so the usual lookup of a secret by `id` finds nothing. For that envelope, the receiver tries the registered secrets that have no `id` yet. If one of them verifies, the receiver echoes the challenge and binds the `id` to that secret, which allows the normal lookup for later POSTs. Ingrid's proxy must also keep the envelope to itself: the receiver does not pass it on to the client SDK.